"Correlation Is Not Causation" is one of the cautions in the statistical-analysis skill of Anthropic's Data Analyst plugin. On finding a correlation between A and B, Claude is to consider explicitly reverse causation (B may cause A), confounding variables (C may cause both A and B) and coincidence (with enough variables, spurious correlations are inevitable). In the skill's illustration, it is acceptable to say "Users who use feature X have 30% higher retention", but not, without more evidence, "Feature X causes 30% higher retention".